The value `2026-10-21` shows up in the example request for adding a Workspace member with the Claude API, sent as a header alongside `Content-Type` and `Authorization`:

```
anthropic-version: 2026-10-21
```

A call to the beta Create Workspace Member endpoint does not have to include this line, since the endpoint lists it as an optional string. The header in question is `anthropic-version`.